A marketing coordinator who joined his company last month needs to start a new planning document in Lucid. He has noticed that his teammates' documents share a consistent look, and he doesn't want his to be the odd one out.

The Lucid plugin for Claude includes a skill for this moment, called `find-and-use-lucid-templates`. It is a guide for creating new documents, and it covers how and when to use template documents. The stated aim is that new documents align with four things: company standards, user preferences, best practices and stable formatting.

With the plugin added to Claude from the Claude marketplace, the coordinator can ask for the new planning document and say that it should follow the company's template. This skill is the plugin's guidance on whether a template applies and how to use it.